Claude Code, Anthropic's command line tool for agentic coding, is installed with one npm command, according to the October 2025 article "Fix software bugs faster with Claude":

```
npm install -g @anthropic-ai/claude-code
```

It is then launched inside a project with:

```
claude
```

In the same article Anthropic claims that, with Claude Code analyzing the entire codebase and examining its dependencies, typical debugging time drops from hours to minutes.